**Decision guide: matching a need to a part of the HCLTech–Anthropic partnership**

Anthropic and HCLTech's partnership, announced on October 21, 2026, had several parts. This guide maps a client's goal to the part that was planned to address it, as described on that date.

**To test Claude before deploying it:** look to the dedicated Anthropic Business Unit and Center of Excellence at HCLTech. Its forward-deployed engineers were to set up secure sandbox environments in which clients can run Claude against their own systems and data first.

**To prepare staff and the organization:** the Center of Excellence is again the relevant part. Its announced tasks were training client workforces, helping engineering teams adopt AI-native practices, and building the organizational controls for running agents safely at scale.

**To use Claude inside a software product:** check the first three HCLSoftware products named for embedding.
- Endpoint management points to HCL BigFix.
- Application security testing points to HCL AppScan.
- Data and analytics points to the Actian AI analyst.

**To receive IT support, code remediation, or digital employee services from HCLTech:** these are delivered through AI Force, the platform on which HCLTech runs IT services for its clients. Claude and Claude Code were to go into AI Force together with policy guardrails and exception handling. The announced division of labor gave routine work to agents and left HCLTech engineers overseeing high-impact changes.